Suppose your product shows only your own brand, and the customers using it never learn that Claude generates the replies. Anthropic nevertheless receives their requests under your organization, because your organization is the one calling the Claude API. Keeping the model's name out of view leaves this link between request and caller untouched. To let Anthropic distinguish these end customers from your own usage and from one another, you create user profiles and send a profile's ID on every request made for that customer.